**Study notes: when Claude Code's classifier does not have the last word on a protected write**

Claude Code's classifier is a model that reviews actions in your place. Writes to protected paths, which hold repository state and Claude's own configuration, are routed to it in `auto` mode and in some `plan` sessions.

**The normal route.** Suppose you start an `auto` session and pass a file to `--mcp-config`. That file is protected, as is any file passed to `--settings` or `--agents` at startup, so the classifier decides on an edit to it. `remote-settings.json` is also protected. It is the stored copy of an organization's server-managed settings, kept with its signature, sync, and consent files in `~/.claude` or the directory `CLAUDE_CONFIG_DIR` points to.

**Departure 1: restricted sessions.** When the session was started with `--restricted` (Claude Code v2.1.248 or later), the classifier can't approve protected-path writes.

**Departure 2: symbolic links.** If Claude requests a path that isn't itself protected, and the symlink check resolves it to a protected path, you are prompted instead. This applies in the modes that route protected-path writes to the classifier.

**Departure 3: in-place plugins in `plan` mode.** On Claude Code v2.1.339 or later, the folder of an enabled plugin that loads in place from a local marketplace is protected, or the plugin's components when you start Claude Code inside that folder. When `plan` mode routes protected-path writes to the classifier, an edit to the plugin's files can prompt you instead.

**Self-test.** In `auto` mode, Claude writes to `notes.txt`, which is a link to a file in `.git`. Who is asked? You are, because only the resolved path is protected.